**Cross-session messages held for approval after a typo in Claude Code settings**

Cross-session messages can end up held for your approval because of a mistyped setting value, such as `"reject"` where `"refuse"` was meant. Claude Code disregards a value it doesn't recognize in a user, project, local, or `--settings` file and, since v2.1.248, warns about it. In managed settings the same mistake counts as `refuse` instead. The fix is to delete the key or choose `"accept"`, `"hold"`, or `"refuse"`, the only values allowed for `crossSessionInbound`.